**Anthropic's August 21, 2026 cyber defense initiatives and their stated purpose**

Anthropic's cyber defense initiatives of August 21, 2026 were the integration of Claude Mythos 5 into partners' tools, Claude Security scans running on Claude Mythos 5, the Defender Advantage Fund, and the expansion of the Cyber Verification Program. Anthropic described them as a continuation of its efforts to make the defensive capabilities of frontier models available to more people and organizations, and to support the open-source community in hardening its projects against attack.